Each time the `/privilege-log-review` skill in Anthropic's litigation-legal plugin (claude-for-legal repository) makes a pass over a privilege log, it follows the in-house team's own marking rules and review mechanic. Those settings are gathered at setup, when the team states how it marks documents, whether review happens inline, in a queue or both, and its default posture on subjective calls, given as mark and flag. The skill that asks these questions is `/cold-start-interview`, under privilege conventions in its House style pillar.